**Must I delete `minimum` from my schema by hand in Rust?**

*I thought the only option with Claude was to strip such rules out and lose them completely.*

The Rust SDK offers another route. Claude structured outputs make a response follow your JSON schema, but the API doesn't support every constraint, and `minimum` is one it doesn't. Unsupported features return a 400 error. Pass the raw schema through `anthropic::json_schema::transform()` before sending it, and the function moves those unsupported constraints into the field descriptions, so the rule travels as descriptive text instead of as a schema keyword.

The order is: build or load the schema, transform it, then send it in the output config's `format`. The usual preparation for raw schemas also applies: `additionalProperties` is `false` on every object, and keywords outside JSON Schema, such as OpenAPI's `nullable`, are removed.